**Order question for Claude Managed Agents (beta): message first and then stream, or the other way round?**

Stream first. A session's SSE (server-sent events) stream hands you only what happens after the moment you open it, so anything the session emits between your send call and a late subscription never shows up on that connection. In the Java SDK, the safe shape is to nest the send inside the try block that opens the stream:

```java
try (var stream = client.beta().sessions().events().streamStreaming(session.id())) {
    client.beta().sessions().events().send(session.id(), EventSendParams.builder()
        .addEvent(BetaManagedAgentsUserMessageEventParams.builder()
            .addTextContent("Explain the build script")
            .build())
        .build());

    for (var event : stream) {
        // handle each event
    }
}
```

Looping over `stream` directly with for-each requires Java SDK 3.3.0 or later.